### Which key holds `event.id`: a side-by-side view

`user.tool_confirmation` and `user.custom_tool_result` are the two events that a Claude Managed Agents client can send in reply to a custom tool call. Both point at the same `agent.custom_tool_use` event, but they name the reference differently. The confirmation stores it in `tool_use_id`, and the result stores it in `custom_tool_use_id`. In Python:

```python
confirmation = {
    "type": "user.tool_confirmation",
    "tool_use_id": event.id,
    "result": "allow",
}
result = {
    "type": "user.custom_tool_result",
    "custom_tool_use_id": event.id,
    "content": [{"type": "text", "text": "All 42 tests passed."}],
}
```